A logistics company connected Claude to its internal shipment database months ago, through an early-access tunnel in claude.ai. The platform engineer now wants the current release and worries that dispatchers will lose access if she waits.

Waiting is safe in that respect: a research preview MCP tunnel in claude.ai (Claude Enterprise) keeps working. Before she migrates it, she should check four things:

1. **Access:** whether the organization has access to MCP tunnels, since research preview access doesn't carry over.
2. **Tunnels API key:** whether the install used one, in which case an Owner revokes it before she starts.
3. **IP allowlist:** it applies to connect tokens, so an install that uses one needs an entry.
4. **Beta token:** on release 3.0.0 or later, she doesn't rotate it for an upgrade.

After those checks, the tunnel's page in **Organization settings > Tunnels** shows which migration path applies.